Forty-nine targeted commands make up the curated set offered by the Bling connector in the Claude marketplace. The stated aim of that set is to keep token usage to a minimum so that AI sessions stay cost-effective. The connector is Bling MCP, which links a Bling ERP account to Claude, and both the count of 49 and the efficiency claim come from its marketplace listing.